**Q: I tend to think of requests and fixes at random moments. In the redesigned Claude projects, do I have to organize them myself before sending them?**

No. In a redesigned Claude project, announced in beta for Team and Enterprise plans on November 30, 2026, you send each ask or fix as it occurs to you. Claude sorts each one into its own thread, a separate line of work inside the project, and runs the threads in parallel. New work builds on what the project already knows, so decisions you made earlier carry forward into later requests. You also see, in one place, what is finished and what needs your attention.